Any one of MYOB, NetSuite, QuickBooks, Xero or Zoho Books is enough to unlock a ledger-dependent skill in Anthropic's small-business plugin, because such a skill states its requirement as a ledger and lists all five rather than demanding a particular product. The router's connector map follows this pattern too. The principle is gating by category instead of by vendor, one of the practical consequences spelled out in the plugin's `shared/connector-neutrality.md` file.